**I've built plenty of webhook-style integrations, so two things come to mind about Claude's inference hooks. I'm assuming the requests to our server are signed, and that we get a say in how failures are handled. Correct?**

Correct on both points. Anthropic said, when it announced inference hooks in beta on August 5, 2026, that requests are signed and that failure handling is configurable. Inference hooks hold each governed prompt in claude.ai, Cowork, and Claude Code until an organization's AI security server gives an allow or deny verdict. In that arrangement the requests carry a signature, and the handling of failures is something that can be configured. The beta is for Enterprise organizations.